**Reaching a user outside the Claude Code window from a mod**

When a mod needs a notification issued by the terminal rather than drawn inside Claude Code, the user stays in control of how it arrives. Their `preferredNotifChannel` setting picks the channel, the mod can't override it, and it is the only control, since Claude Code applies no rate limit to a mod's notifications. What the mod does control is the text and, optionally, a non-empty `{ title }` displayed unchanged in place of the mod's name. The call for this is `$.ui.notify(text)`.